**List Plugin Installation Settings and member-owned Plugins**

`GET /v1/organizations/plugins/{plugin_id}/installation_settings`, the List Plugin Installation Settings endpoint in the Claude API's Plugins API (Claude Enterprise organizations only), works for organization-owned Plugins. When `plugin_id` names a member-owned Plugin, the response is a 404. The reason is that a member-owned Plugin has shares instead of installation settings, the records that say which members an organization-owned Plugin is for.